**Comparison: three ways to show activity while a Claude agent reasons**

Long agent runs on the Messages API can look idle to users. Claude may be using adaptive thinking, its reasoning step before an answer, around one tool call or between several. By default the response leaves out the text of that reasoning. Three features put something on screen.

| Option | What users see | Condition to note |
| --- | --- | --- |
| Streamed summary | A readable summary of the thinking as it arrives, then the answer | On Claude Opus 5.6 and Claude Sonnet 5.6, it arrives after the reasoning ends |
| Thinking titles | A short status line while Claude thinks | Uses the `thinking-display-titles-2026-12-01` beta header and isn't HIPAA eligible |
| Progress updates | Short notes between tool calls on what Claude found and what comes next | The reasoning stays hidden |

Titles carry the one HIPAA exception. Thinking on `/v1/messages` is eligible for HIPAA readiness and for zero data retention, where restrictions apply to Covered Models. If an organization is HIPAA-enabled, though, a request that includes the titles header fails with a 400 error.

Your display choice doesn't change what the tool loop has to return. A response holds Claude's reasoning in thinking blocks and redacted thinking blocks, which come with summaries and signatures. Add the whole response to `messages` and send the blocks back unchanged, even empty ones. They are required when you return tool results, and they let the agent keep its reasoning from one turn to the next. You pay for all thinking as output tokens whether or not users see it.